**Q: I rebuild my dev container fairly often. Will Claude Code make me go through the browser login on first launch every time?**

It doesn't have to. Claude Code can skip the first-launch login prompt when it finds an earlier sign-in, and rebuilding a dev container that keeps your credentials in a volume is one such case. Another is running `claude auth login` in your shell before your first session.

The skip isn't guaranteed. The prompt can still appear if the earlier sign-in expired and can't be refreshed, if an administrator set `forceLoginOrgUUID` in managed settings, if your sign-in isn't the kind that `forceLoginMethod` requires, or if you run a Claude Code version before v2.1.290.